**Q: build-dashboard skill, `formatValue`: which formats, and what happens with an unknown one?**

Three formats are supported by `formatValue(value, format)`, the number-formatting helper in the build-dashboard skill of the data plugin in Anthropic's knowledge-work-plugins repository: `'currency'`, `'percent'` and `'number'`. Any other format string reaches the default branch of the switch, which returns `value.toString()`. The `'percent'` format prints the value with one decimal place and a `%` sign:

```javascript
case 'percent':
    return `${value.toFixed(1)}%`;
```

```javascript
default:
    return value.toString();
```

The percent branch does not multiply by 100, so passing 42.5 prints `42.5%`, and passing 0.5 prints `0.5%`. An unrecognized format gives no dollar sign, abbreviation or rounding.